**Repository rules for contributors and coding assistants: Claude integration in Java**

This Gradle repository calls the Claude API through the Anthropic Java SDK. The rules below apply to every change that touches that integration.

**Rule 1: Declare the SDK in one line.**

```groovy
implementation("com.anthropic:anthropic-java:3.24.0")
```

**Rule 2: Add the right Google artifact.** A module that targets Claude Models on Google Cloud (Anthropic managed) declares `anthropic-java-google-cloud` alongside `anthropic-java`, with an identical version. That artifact is in beta. Do not confuse it with `anthropic-java-vertex`, a separate cloud artifact that is added in the same way.

**Rule 3: Default to environment credentials.** Use `AnthropicOkHttpClient.fromEnv()`, particularly for local development, so that keys stay out of the code. The form `AnthropicOkHttpClient.builder().apiKey("your-api-key").build()` is allowed only where a specific key must be injected.

**Rule 4: Name the workspace when the key doesn't.** A key that isn't scoped to a single workspace calls for the third setup, which puts the workspace id in a header named `anthropic-workspace-id`:

```java
AnthropicClient client = AnthropicOkHttpClient.builder()
    .fromEnv()
    .putHeader("anthropic-workspace-id", "wrkspc_...")
    .build();
```

**Rule 5: Look up unknown names with shell tools.** To find a class or builder method, run `jar tf <anthropic-java-core jar> | grep -i <term>` or `javap -classpath <jar> com.anthropic.models....`. Then write the code and compile it, treating each `cannot find symbol` error as a pointer to a wrong member.

**Rule 6: No reflection helpers.** Do not compile and run a separate program to list SDK members. In many environments the first build takes long enough to be sent to the background, which leaves you in a polling loop.